# How to check a Claude Code setup for broken configuration

Claude Code 2.1.359 (January 5, 2027) added clearer reports to several commands. On that version or later, this sequence covers environment variables, MCP servers, skills and plugins.

**1. Check the concurrency variables.**

```bash
claude doctor
```

The release made `claude doctor` name an invalid value of `CLAUDE_CODE_MAX_CONCURRENT_SUBAGENTS` or `CLAUDE_CODE_WORKFLOW_MAX_CONCURRENT_AGENTS`. Correct whichever one it names.

**2. Check MCP servers and connectors.**

```bash
claude mcp list
```

Both `claude mcp list` and `claude mcp get` were changed to say when your claude.ai connectors couldn't be loaded. If a connector that you expect is absent, look for that message before you conclude that it was removed.

**3. Check background MCP work.** Open `/tasks` in a session. Background MCP tasks gained the server's status message there while they run, and the message takes the place of the raw task ID when they complete.

**4. Check skills and commands.** Open the `/` menu or run `/help`. Frontmatter is the block of metadata at the top of a skill or command file. When it couldn't be read, earlier versions only showed the file's first heading. Version 2.1.359 made both places say that the frontmatter couldn't be read, so fix the frontmatter of any entry marked that way.

**5. Read the output when removing a plugin.** `claude plugin uninstall` was improved to say when the project's `.claude/settings.json` still enables the plugin. It also explains how to disable the plugin just for you.